# How to move an application from Claude Opus 5.5 to Claude Opus 5.6

Claude Opus 5.6 succeeds Claude Opus 5.5 as the current Opus and the default model on the Claude API. The budget needs no revision: input stays at $4 per million tokens, output at $20 and cache reads at $0.20. It offers 1M context and 128K max output, thinking is always on, and effort defaults to `medium`. The steps below cover retention, history and response handling.

1. **Confirm data retention.** Claude Opus 5.6 needs 30-day retention. The exception is an organization that Anthropic has authorized to use the model with zero data retention.

2. **Stop rewriting earlier turns.** Thinking blocks are the parts of a response that hold the model's reasoning, and editing earlier turns of a conversation invalidates them. The history-editing check that guards this is enforced for every account on Claude Opus 5.6.

3. **Review fallbacks to older models.** Thinking blocks produced by Claude Opus 5.6 don't carry to earlier models.

4. **Keep conversations in the right account.** A Claude Opus 5.6 thinking block works only in the account that produced it or in an account linked to that one.

5. **Handle a new way to stop.** Requests that use structured outputs or strict tools can stop with `schema_enforcement_failed`. Add a branch for it ahead of any code that parses the result.

6. **Adjust progress displays.** With `display: "summarized"`, Claude Opus 5.6 delivers the summary text only when the thinking block ends, so an interface has no summary to show while that block is still open.

Steps 2 through 6 apply equally to Claude Sonnet 5.6. Step 1 does not, because Claude Sonnet 5.6 doesn't require data retention.